**I've unpacked plenty of tarballs in production. Was security really a strong enough reason to drop archives from skills over MCP?**

The Core Maintainers judged that unpacking is an attack surface disproportionate to the benefit. SEP-2640, the Model Context Protocol (MCP) Skills Extension created on 2026-04-23, lists what safely extracting a remote server's archive requires defending against:

* decompression bombs
* path traversal
* links resolving outside the skill directory
* case- and Unicode-normalization collisions that silently overwrite `SKILL.md`
* setuid and setgid bits
* non-regular file entries such as device nodes

Every host would have to implement that whole checklist correctly, and a host that got any item wrong would be exploitable by any server it connects to. Serving a skill as individually addressable resources has no comparable surface. Compatibility was the second reason for removal.